Which experiment goes first? A maintenance technician's manual-lookup tool on the Claude API answers slowly on the factory floor, and its developer has an eval, an approved budget and a dozen speed ideas on sticky notes in no particular order.

Once the plan is agreed and the baseline (the current setup) has run, a measured latency search tests in this sequence:

1. Measure caching.
2. Sweep model x effort x thinking together. Each mix of the three is a configuration.
3. Measure every other change once.
4. Try combinations of those changes, meaning sets switched on together, on the best configurations.

The developer sorts the notes into these four groups. Notes about model, effort or thinking all land in the single joint sweep. The staging exists because crossing every change with every other is unaffordable on any real eval.